A product manager for a piano-tuning scheduler reads a captured request and stops at a line she does not recognize:

```text
anthropic-beta: mcp-client-2026-09-15
```

She asks the developer whether it is leftover debugging. The app has Claude check tuners' calendars on a Model Context Protocol (MCP) server inside the company network.

The line is deliberate. It is a beta header, the Claude API's means of giving developers access to experimental features and new model capabilities before they become part of the standard API. The scheduler reaches its server through an MCP tunnel on Claude Platform, a research-preview feature connecting a workspace to private MCP servers, and Messages API requests that use a tunnel require such a header. `mcp-client-2026-09-15` is one accepted value; `mcp-client-2026-11-21` and `mcp-client-2025-11-20` are the other two. The request needs one of the three, so the developer keeps the line.